**I maintain a library that wraps Claude across several clouds. Where exactly must I force base64 encoding for images?**

Force it on three platforms: Amazon Bedrock, Amazon Bedrock (bedrock-runtime), and Claude Models on Google Cloud (Google managed). These accept only base64 image sources, meaning image data embedded in the request body. On Amazon Bedrock, that holds for Managed Agents as well as the Messages API.

No base64-only restriction is listed for the other four: the Claude API, Claude Platform on AWS, Claude Models on Google Cloud (Anthropic managed), and Microsoft Foundry. Branch on the specific offering and not on the cloud vendor, because AWS and Google Cloud each have offerings on both sides. Separately, on the Claude API, Claude Platform on AWS and the Anthropic-managed Google Cloud offering, an organization admin can turn off images by URL.